**Q: My LLM grader gives suspiciously high marks to nicely formatted answers from our Claude app. Is that a known thing, and how do I guard against it?**

It's a known failure mode. A model judge, meaning an LLM that scores your app's outputs, is convenient and usually reasonable, but it can fixate on surface features and it can be gamed. Rewarding presentation over substance fits that pattern. Two safeguards apply. Before locking in the rubric, show graded examples to the person who owns the eval, so they can confirm that the grades reflect what matters. And wherever a programmatic check exists, prefer it over the judge: if code can decide whether an output is right, let code decide.